A twelve-person architecture studio uses Claude on a Team plan. Staff copy Claude's output into other tools and email files around so that colleagues can see the work. Tomás, the studio's Primary Owner, wants everyone to open a single hosted page instead.

Claude artifacts fit this need. With the feature on, users can create artifacts, publish them to a shareable page hosted by Anthropic, and share them within the organization. Tomás enables it in this order:

1. In Organization settings > Capabilities, turn on "Cloud code execution and file creation." This step comes first.
2. Go to Organization settings > Artifacts.
3. Turn on Artifacts.

The same steps apply on Enterprise plans. An Owner or Primary Owner can perform them, and on Enterprise so can someone in a custom role with the appropriate admin permissions.